Marcus, a freelance developer, is filling in the developer portal to submit his recipe-planning MCP connector to the Claude directory. He expected only to enter details about his server, but one step asks him to vouch for testing he has not finished.

That step is **Test & launch**. In the connector submission portal, it asks the author to confirm having exercised every tool of the MCP connector, both through the MCP Inspector (https://modelcontextprotocol.io/docs/tools/inspector) and as a custom connector in Claude.

Marcus has run his tools in the Inspector but has never connected the server to Claude itself, so he cannot truthfully confirm yet. He adds it as a custom connector in Claude, tries each tool, and then returns to **Test & launch**. Doing both rounds of testing before opening the portal avoids this interruption.